**Glossary: terms that describe the status of Claude Managed Agents**

**Agent configuration.** The reusable, versioned definition of an agent's persona and capabilities in Claude Managed Agents, bundling its model, system prompt, tools, MCP servers and skills. It is one sub-feature of Managed Agents, and it is in beta.

**Applicable endpoints.** The API paths to which the Managed Agents data handling status applies. There are three of them: `/v1/agents`, `/v1/sessions` and `/v1/environments`. None of the three is eligible for HIPAA, and none is eligible for zero data retention outside the Legacy ZDR exception defined below.

**Beta header.** The mechanism on Claude Platform for using experimental features and new model capabilities ahead of their arrival in the standard API. A developer who builds agent configurations is using a beta feature of this kind.

**HIPAA status.** One of the two data handling statuses given for Managed Agents. Its value is "Not eligible", and it extends to every Managed Agents sub-feature, agent configurations included. A workload that requires HIPAA eligibility cannot obtain it from any part of Managed Agents.

**Legacy ZDR exception.** The single carve-out in the data handling terms of Managed Agents. It covers self-hosted Managed Agents under Legacy ZDR, and it modifies only the zero data retention status. The HIPAA status has no counterpart to it.

**Zero data retention (ZDR) status.** The other data handling status. Its value is also "Not eligible", but it differs from the HIPAA status in carrying an exception, the Legacy ZDR one. A reader comparing the two statuses should therefore expect the same headline value with different fine print: one exception for ZDR, and none for HIPAA.